**Q: Our Primary Owner enabled HIPAA on our Claude Enterprise org, and Claude Code and Cowork both still open fine. So they're covered by the BAA now?**

Not by that step alone. Applying the HIPAA configuration to Claude Code (local mode) and Cowork (local mode) is separate from enabling HIPAA. Without the configuration, members can keep using both products where an Owner has them turned on, but Anthropic's Business Associate Agreement (BAA) covers only one case: Claude Code in the terminal and in the Code tab of Claude Desktop, with zero data retention (ZDR) for Claude Code. ZDR is offered to qualified accounts only. Claude Code without ZDR for Claude Code is not covered in such an organization, and Cowork isn't covered either.